**A status line that was never stored**

A harness tacks "3 files open" onto the outgoing user message but saves only what the user typed. When the history is replayed, that turn comes back without the line, or with a freshly computed one. Claude Mythos 5.1, like other Claude API models with preserved thinking, signed its reasoning against the version that included the original line, so the replay is a mismatch. Reminders and token counts handled this way fall under the same audit category, called injection.